**`client.organization().plugins().installation_settings()` in the Anthropic Rust SDK**

`client.organization().plugins().installation_settings()` is the Anthropic Rust SDK resource for an organization plugin's installation settings. It has three methods. Both `update` and `remove` address a setting through the `{target}` path segment, whereas `list` uses the path without it. Awaiting a call returns the type shown in the table.

| Method | Endpoint | Returns |
| --- | --- | --- |
| `update(InstallationSettingUpdateParams)` | `POST /v1/organizations/plugins/{plugin_id}/installation_settings/{target}` | `PluginInstallationSetting` |
| `list(InstallationSettingListParams)` | `GET /v1/organizations/plugins/{plugin_id}/installation_settings` | `Page<PluginInstallationSetting>` |
| `remove(InstallationSettingRemoveParams)` | `DELETE /v1/organizations/plugins/{plugin_id}/installation_settings/{target}` | `DeletedPluginInstallationSetting` |